A machine learning researcher has a score she needs to raise and a long list of experiments that nobody has time to supervise. She asks what kind of task an agent can keep improving after everyone goes home.

Nuro's answer is a task with a clear, measurable signal. Anthropic's August 7, 2026 article reports that Kai Zhou's team uses auto mode in Claude Code, where a classifier checks actions in place of manual approval, to power long-running research agents. These agents hill-climb the evaluation metrics behind Nuro's autonomous-driving stack. Overnight, an agent can study false negatives flagged by the evaluation suite, draft a proposal, run experiments and keep iterating on the results.

The approach extends to any task with a clear evaluation method, because the metric tells the agent whether it is improving or regressing. Another Nuro team uses it to shrink a specific binary's memory footprint.